`pip install "anthropic[webhooks]"` provides the `standardwebhooks` import that Python code uses when it verifies Claude Managed Agents (beta) webhooks. The client takes its signing secret from the `ANTHROPIC_WEBHOOK_SIGNING_KEY` environment variable. In a Flask POST route, pass the request text and headers to `client.beta.webhooks.unwrap()`, and turn a verification error into a 400 response.

```python
from flask import Flask, request
import anthropic
import standardwebhooks  # pip install "anthropic[webhooks]"

client = anthropic.Anthropic()  # reads ANTHROPIC_WEBHOOK_SIGNING_KEY from env
app = Flask(__name__)


@app.route("/webhook", methods=["POST"])
def webhook():
    try:
        event = client.beta.webhooks.unwrap(
            request.get_data(as_text=True),
            headers=dict(request.headers),
        )
    except standardwebhooks.WebhookVerificationError:
        return "invalid signature", 400

    return "", 200
```